**Onboarding memo: why our Claude coding agent drops old file reads**

Welcome to the team. When you first study the agent, you will notice that Claude does not see every file it read earlier in a session. That is deliberate, and it comes from context editing, a beta feature of the Claude API that selectively removes content from a growing conversation history.

Lower cost and staying within limits are part of the reason we use it. The larger part is quality. Context is finite, each addition yields diminishing returns, and material that no longer matters weakens the model's focus. Context editing lets us decide at runtime, in fine detail, what Claude receives.

Our agent calls tools constantly. It opens files, runs searches, and moves on. After Claude has processed a file's contents or a page of search results, that output is no longer needed. Tool result clearing, identified as `clear_tool_uses_20250919`, is the context editing strategy best matched to that kind of tool-heavy agentic workflow.

The mechanics are short. Nothing happens until the conversation context exceeds the threshold we configured. From that point the API automatically clears tool results in chronological order, beginning with the oldest. Each cleared result is replaced by placeholder text that tells Claude the content was removed.

Please don't copy this setup into every project by habit. For most long-running conversations, server-side compaction is the primary way to manage context, and it is generally preferred to compaction done client-side in an SDK too. We use context editing here because this agent is one of the specific cases that needs finer control over exactly which content gets cleared.